**Datasite plugin for Claude: what can it actually do?**

The Datasite listing in the Claude marketplace names five jobs that the plugin handles in a Datasite virtual data room, the workspace used for M&A deals. You can set up folder structures, invite users, search documents, track buyer Q&A, and audit data room readiness. All five are done through natural language, meaning that you describe the task to Claude in ordinary words. You might, for example, ask Claude to find a document in the data room or to report where buyer questions stand.